A platform engineer at a biotech firm supports developers who use auto mode in Claude Code. She wants its classifier, the component that decides what auto mode blocks, to recognize the company's own repositories, storage buckets and internal domains, without visiting each developer's desk.

An `autoMode` block in server-managed settings does this. It configures the auto mode classifier so it knows which repos, buckets and domains the organization trusts. It is delivered like any other server-managed setting: an Owner or Primary Owner on a Claude for Teams or Claude for Enterprise plan adds it as JSON at **Organization settings > Claude Code > Managed settings** in the claude.ai console and saves.

The entries affect what the classifier blocks. The `environment`, `allow`, `soft_deny` and `hard_deny` fields come with important warnings in the "Configure auto mode" guide, which she should read before writing the block.